A surf school rents beach cabins by the night and also sells boards and wetsuits online. Its developer needs patterns for both businesses, since a cabin depends on dates and a wetsuit does not.

Two runnable examples in Claude for commerce, an open-source reference blueprint for commerce agents on Claude, map onto this split. For the gear shop, the retail example has a storefront with search, comparison, plans, cart, checkout, and memory over the built-in components. Its merchant portal offers a daily digest, staged restocks and listing fixes, and the analysis delegate (which runs read-only queries) over a SQL view.

For the cabins, the travel example gives the storefront date-bound inventory and an itinerary component. Its merchant portal has an occupancy calendar and date-window rate moves. Both examples use fictional data and live at github.com/anthropics/commerce-agents.